**A field change that lasts for all remaining turns**

In Go, a developer working with the message thread helper (Claude API message threads, beta) changes a field for future turns by plain assignment:

```go
thread.Params.MaxTokens = 2048
```

No request results from that line, and the value holds for each later turn rather than only the next one. After the thread's first response, the same technique fails for `system`, `tools` or any fixed field, meaning a field that has to stay equal to what the thread stored. Other SDKs use a method: `thread.Update(p => p with { ... })` in C#, `thread.update(b -> ...)` in Java, `$thread->update([...])` in PHP and `thread.update(...)` elsewhere.